On the feature list of a code-review bot sold to web agencies, one line promises an option under which the agency's data isn't retained. The developer has services on Claude Platform on AWS and on Claude Models on Google Cloud (Anthropic managed) and needs to know where the company agrees to the terms.

The option is zero data retention (ZDR) for end customers, and it is part of setting up user profiles, the records that attribute requests to customers such as these agencies. On both platforms, the company accepts the **Platform Zero Data Retention terms** in the Verification Portal, and the developer should look up how to open the portal on each platform. A company that offers ZDR to end customers should also plan how to separate traffic with its Anthropic account team before linking anything. Requests send the agency's ID in the `anthropic-user-profile-id` header.